**Writing a model entry so our self-hosted Claude Managed Agents server can use a model newer than its release. Anything easy to miss?**

Set `effort_default` in the entry. That field gives the model its default effort level. If you leave it out, the newer model can inherit an earlier model's default effort level.

A typical reason to add a model entry is that a server on the `anthropic` or `bedrock` inference provider can't read the provider's model list, and the entry lets it use the model without that list. Whatever your reason, include `effort_default` whenever you add an entry. Because the entry is a settings change, restart your servers afterward.